**The one command that connects Claude Code to PostgreSQL**

A backend engineer named Tomasz keeps a text file of exported table definitions and feeds it to Claude Code whenever he writes a reporting feature. The file goes stale each time someone adds a column, so he wants Claude to look at the live analytics database.

He can register DBHub, a Model Context Protocol (MCP) server that links Claude to a relational database, by running this in his shell:

```bash
claude mcp add --transport stdio db -- npx -y @bytebase/dbhub \
  --dsn "postgresql://readonly:pass@prod.db.com:5432/analytics"
```

The `--transport stdio` option selects the stdio transport, and `db` is the name Claude Code lists the server under. After the `--` comes the command that starts the `@bytebase/dbhub` package, with the connection string in `--dsn`. Tomasz swaps in his own host, database and credentials, and he keeps the user read-only so that Claude's queries can't modify data.